An organization that runs agent sessions on Claude Managed Agents (beta) has two kinds of limits to plan for. Tokens consumed by model inference within a session count against the standard input and output tokens-per-minute allowances, ITPM and OTPM. Calls to the Managed Agents endpoints are counted separately from Messages API token limits, by number of requests, under the per-organization requests-per-minute (RPM) limits.